Merit decisions on a received cease-and-desist letter belong to counsel, and the triage memo says so near the top. It describes itself as a structured read supporting counsel's decision on routing and response: an intake scan with an analysis of options rather than an opinion on legal merit, with each statute, rule and case it cites marked for SME verification. This notice, headed "READ FOR TRIAGE, NOT OPINION", is part of the memo template in `/ip-legal:cease-desist`, from the ip-legal plugin in Anthropic's claude-for-legal repository.